**The API already restricts characters in tab titles and URLs. Doesn't that take care of prompt injection through tab metadata?**

It doesn't. In the Claude API's browser use tool (`browser_toolset_20260801`), the titles and URLs you list in a `browser_state` block (the report of open tabs) originate from the page, and the API renders them into text Claude reads. That makes them a prompt-injection surface: page-controlled text that can reach Claude. The length cap of 4,096 characters and the ban on control characters are a minimum, and they aren't a defense.

URLs need particular care, because the API renders tab URLs verbatim. Sanitize page-supplied URLs in your own code before you populate `tabs`.